Chloe is an hour into a Claude Code conversation with Opus 5 as her main model. She wants a Sonnet model to give second opinions, but that pairing isn't accepted.

Second opinions come from the Claude Code advisor, a model that Claude consults during a task, and an advisor must rank at or above the main model. Opus 5 or later accepts only Fable or Opus 5 or later. To use an advisor that the current main model doesn't support, Chloe switches to a compatible main model with `/model`. Sonnet 4.6, for example, accepts Fable, Opus, Sonnet, or Haiku 5.5.

Because she is switching mid-conversation, she then runs `/compact` or `/clear` to make sure the advisor applies. The advisor is deprecated and turns off in January 2027.